**Q: My understanding is that the MeisterTask MCP server has separate tools for note comments and note discussions, including one for resolving a discussion. Correct?**

Correct. MeisterTask's Claude marketplace listing shows three tools for each. The comment tools create, update, and delete:

```
mt_notes_comments_create
mt_notes_comments_update
mt_notes_comments_delete
```

The discussion tools create, list, and resolve:

```
mt_notes_discussions_create
mt_notes_discussions_list
mt_notes_discussions_resolve
```

Both sets share a create action and differ in the other two. All six belong to the MeisterTask MCP server, which connects a MeisterTask workspace to an AI assistant and lets the assistant act once it has been authorized.